Whether a Managed Agents agent on Amazon Bedrock may fetch URLs that appear in the text of user messages is an all-or-nothing setting, with no list of tools attached. Server tool results allow finer control: `server_tool_results` offers `except` and `only` variants holding tool lists in addition to `all` and `none`. The Anthropic Terraform provider's `anthropic_beta_bedrock_agent` data source shows the user-message setting read-only, with `all` and `none` as the sole variants, in the `user_input` block.

```text
tools.agent_toolset_20260401.configs.web_fetch.url_sources.user_input.all
tools.agent_toolset_20260401.configs.web_fetch.url_sources.user_input.none
```